**We already have a commitment with Anthropic. Can it go toward GitLab?**

It can. GitLab is available through the Claude Marketplace, and its listing there says that if you have an existing Anthropic commitment, you can apply it to the purchase. The condition is that the organization already holds such a commitment. To get started, the GitLab listing offers a "Request to buy" option and invites buyers to contact the team to find the right path for their organization. What you would be buying is GitLab's DevSecOps platform, which is listed on the Claude Marketplace as a "Powered by Claude" product.